**`/ultrareview` or `/code-review ultra`: which one is the real command?**

The command for ultrareview, Claude Code's multi-agent cloud code review, is `/code-review ultra`. The shorter `/ultrareview` is an alias for that same command, and the alias exists only when ultrareview is available to your account.

```text
/code-review ultra
/ultrareview
```

If ultrareview is available to you, either line launches the same review. When you write team notes or onboarding instructions, `/code-review ultra` is the form to put down, since it's the command itself and the alias depends on each account's availability. Ultrareview is a research preview, so who has access to it may change based on feedback.